**`tools.memory_toolset_20261030`**

`tools.memory_toolset_20261030` is the memory toolset supported by `anthropic_beta_bedrock_agent`, the Anthropic Terraform provider's resource for a Managed Agents agent on Amazon Bedrock. It has two optional attributes. `configs` is a list of per-tool configuration overrides, and a null value there is treated as an empty array. `default_config` is the default configuration applied to all tools in the set.

```terraform
tools = [{
  memory_toolset_20261030 = {
    default_config = { enabled = true }
    configs        = [{ name = "memory_delete", enabled = false }]
  }
}]
```